# Decision guide: role default or model restriction in Claude Enterprise?

Claude Enterprise offers two role-level ways to shape which model a group works with. A *role default* is a default model carried by a custom role, and it overrides the organization's default for that role's members. A *role restriction* gives a custom role a subset of models, so its members find only those in the picker. A restriction can also cap the highest effort level (how much work the model puts into a response) that members may choose on each model. These limits apply only to Custom roles, and Haiku models stay available regardless.

The two usual motives are spend and task fit.

| Situation | Control to use | Why |
|---|---|---|
| A coding team may get more from the most capable model | Role default | The group starts on the model suited to its work |
| A team does routine drafting and may not need that capability | Role default set to a model that fits drafting | The most capable model is usually the most expensive place for routine work |
| A group won't gain significant benefit from a costly model | Role restriction | The model stays out of that group's picker |
| You need a limit on what a group can spend per interaction | Role restriction | A restriction caps per-interaction spend |

Models use tokens differently, so they cost different amounts to run. Most members simply run whichever model they see when beginning a new task, which is why the default steers most of an organization's spend. Choose a default when you want to set where a group begins, and add a restriction when certain models should not be selectable by that group at all.